Two habits from Python have to change when writing Claude Admin API calls in TypeScript. Keyword arguments give way to a single object in braces, so a member listing for an Anthropic organization looks like this:

```typescript
for await (const user of client.beta.organization.users.list({ limit: 10 })) {
  // ...
}
```

Snake case also gives way to camelCase under `client.beta.organization`: `api_keys` becomes `apiKeys`, `rate_limits` becomes `rateLimits`, `service_accounts` becomes `serviceAccounts`, and `external_keys` becomes `externalKeys`.